**Undiagnosed drops during a replay**

If replaying a captured conversation against the Claude API loses its thinking blocks and no diagnosis explains why, check which key made the call. A capture that originated in someone else's organization behaves this way: the blocks are dropped, no cause is given, and the outcome is no evidence about the harness under test. The remedy in preserved-thinking testing is to use an API key from the originating organization.